**Glossary: objects you meet in the Claude Enterprise Spend Limits API**

The Spend Limits API serves Claude Enterprise organizations only; Claude Console organizations cannot use it. SDK names below are from the Python SDK, under `client.beta.organization.spend_limits`.

**`spend_limit` object.** What you receive after setting a per-user override. Its fields are `id`, `created_at`, `updated_at`, `scope`, `amount`, `currency` (for instance `"USD"`) and `period`. Anthropic's example call sends just `scope` and `amount`, and the response reports `period` as `"monthly"`.

**Spend limit ID.** An identifier such as `spl_01AbCdEfGhIjKlMnOpQrSt`. The methods `.retrieve` and `.delete` on `spend_limits` expect one.

**`spend_limit_id` field.** A reference from another response to one configured limit. Look it up with `GET /v1/organizations/spend_limits/{spend_limit_id}`. A null `amount` on the returned row says only that no numeric limit is set.

**Effective row.** A member's entry in `GET /v1/organizations/spend_limits/effective`. Consult it when a configured row has a null `amount`: on the effective row, null means unlimited and `"0"` means the member is held to the plan's included usage.

**Increase request.** A member's request for a higher limit, created by clicking **Request more usage** in claude.ai.

**Increase request ID.** An identifier such as `slir_01AbCdEfGhIjKlMnOpQrSt`. It is the argument to `increase_requests.retrieve`, `increase_requests.approve` and `increase_requests.deny`.

**`spend_summary`.** Live context that a pending increase request normally carries: the requester's effective limit and spend so far this period. It can be `null` when the figures could not be computed, so code that reads it needs a fallback.

**Review queue.** The increase requests still awaiting a decision, obtained by filtering `GET /v1/organizations/spend_limit_increase_requests` to a `status[]` of `pending`:

```python
import anthropic

client = anthropic.Anthropic()
queue = client.beta.organization.spend_limits.increase_requests.list(
    status=["pending"], limit=50
)
```